`input validation errors` is the new category introduced by SEP-1303, a Model Context Protocol (MCP) proposal created 2025-08-05. It merges two earlier categories, `invalid argument` and `invalid input data`. Under the proposal, "invalid argument" is removed from Protocol Errors (standard JSON-RPC errors), and every tool argument validation failure should be reported as a Tool Execution Error in the tool result. SEP-1303 is Final and kept as a historical record, so the current MCP specification is the authority on requirements.